**Questions and answers about finishing AI Fluency for Students**

*What does Lesson 5 cover?*
In the Claude Academy course AI Fluency for Students, Lesson 5 is "Being the human in the loop." It explains that phrase as it applies to AI interactions and guides learners toward a personal commitment to responsible AI use.

*What should a learner be able to do by the end of that lesson?*
There are four goals. The learner should be able to understand what it means to be "the human in the loop," create a personal AI collaboration policy that reflects their values, develop guidelines for responsible AI use in academic and professional life, and build a framework for continued growth in AI Fluency.

*Does the course provide a framework for working with AI?*
Yes. It is called the 4Ds, and it is a framework for thoughtful AI interactions that are effective, efficient, ethical and safe.

*What else does a learner take away?*
Three further things. One is an approach to AI-augmented learning that enhances the learner's own talent, effort and education rather than replacing them. Another is an approach to AI-augmented career thinking and job seeking that maintains authenticity while helping the learner communicate their unique experiences more effectively. The third is a personal AI policy that reflects the learner's individual values.

*How is the completion badge earned?*
The learner takes the final quiz, which is in the lesson that follows Lesson 5.